A copywriter preparing a pitch for a new coffee brand wants to see how rival brands are selling themselves right now: what images they use and what messages they lead with. Adspirer, a plugin on the Claude marketplace, includes competitor ads research for this purpose. Its listing says it can pull any brand's live ads from the public ad libraries and show which ad creative and angles are running. Creative here means the ad's visuals and wording, and an angle is the selling idea behind it. Because the ads come from the public libraries and are live, the copywriter would be looking at what competitors are currently running. She would name the brands she cares about and review what Adspirer pulls.